An unconstrained dependency in a Claude Code plugin is a dependency on another plugin that has no version constraint, meaning no semantic-version range. The declaring plugin then accepts any new release of that dependency. The risk is breakage from upstream changes: if a release renames an MCP tool that your plugin calls, your plugin breaks for everyone who updates. Here `audit-logger` is unconstrained in `.claude-plugin/plugin.json`:

```json
{
  "name": "deploy-kit",
  "version": "3.1.0",
  "dependencies": ["audit-logger"]
}
```